An online travel agency gives Claude access to its booking tools from one Kubernetes cluster that was deployed with default settings. A developer is about to repeat the same deployment in a second region's cluster, again leaving every value untouched.

For an MCP tunnel in Claude Enterprise, the defaults would overshoot. The Helm value `gateway.replicaCount` is 2 by default, each pod counts as one tunnel client, and all installs of a tunnel (its copies of the tunnel stack across clusters and hosts) can total at most three tunnel clients. Two default clusters make four.

The developer picks `gateway.replicaCount` for each cluster before deploying. One option keeps 2 in the existing cluster and uses 1 in the new one. The other lowers the existing cluster to 1 and uses 2 in the new one. Whenever an existing cluster's count changes, the change has to be applied in that cluster.